**Design note: consistent forecast scenarios across an FP&A team using Claude**

**Goal.** Leadership should see one consistent set of scenarios, whichever financial planning and analysis (FP&A) partner owns the number. Four design choices support this.

**Tool access through connectors.** Claude is more powerful when it works directly with the team's systems. A connector is added for each tool that Claude should use, and the person adding it controls the permissions and access.

**Source files where Claude can write back.** The driver model (the forecast calculated from underlying assumptions) and the prior assumptions memo are kept in the working folder or in a connected spreadsheet. The working folder is a folder on the analyst's machine that Claude has been given access to in the Claude desktop app. With this arrangement, new forecast periods and scenario tabs arrive as working formulas placed next to the original model.

**All three cases in one run.** The prompt names base, upside and downside together. This holds the cases to a single driver tree, the structure that links assumptions to results, so the scenarios differ only in assumptions that the team can defend.

**One shared skill.** After an analyst teaches Claude the team's rules and saves the work as a custom skill named `/forecast-scenarios`, that skill carries the driver tree, the scenario sensitivities and the memo format. Sharing it with teammates means that every FP&A partner runs the same model in the same way. The single run keeps the three cases comparable within one forecast, and the shared skill keeps forecasts consistent between people.